**The `Upload` class in the Zoom plugin's S3 example**

`Upload`, from `@aws-sdk/lib-storage`, is the class that streams a Zoom recording into S3 in the Recording Download Pipeline example of the partner-built Zoom plugin (anthropics/knowledge-work-plugins). It receives `s3`, an `S3Client` from `@aws-sdk/client-s3`, and uses multipart upload for large files. `Body` is the download stream, `ContentType` is derived from the file extension, and three metadata keys are attached.

```javascript
const upload = new Upload({
  client: s3,
  params: {
    Bucket: 'your-recordings-bucket',
    Key: key,
    Body: response.data,
    ContentType: getContentType(file.file_extension),
    Metadata: {
      'meeting-uuid': meetingUuid,
      'file-type': file.file_type,
      'recording-start': file.recording_start
    }
  }
});

await upload.done();
```